Restrictions on Covered Models qualify the zero data retention (ZDR) eligibility of one Claude token-spending control. Apart from those restrictions, a call to `/v1/messages` that dials response thoroughness up or down is ZDR eligible. The control in question is effort, and `/v1/messages` with `effort` is the endpoint to which this status applies.